**Q: Quick check: the tax-season-organizer example has the Q2 2025 estimated payment due June 16?**

Correct. The worked quarterly estimate in the tax-season-organizer skill, part of Anthropic's Small Business plugin, gives June 16, 2025 as the due date for the Q2 2025 estimated tax payment. The date appears in the calculation and again in the summary delivered to Sarah, the example's fictional sole proprietor, where the payment line ends with "~USD 15,700 due by June 16, 2025".

That summary is dated April 24, 2025 and carries the labels "For review by your accountant" and "Not tax advice". The June 16 date belongs to the example's 2025 scenario.